A cell culture scientist is checking a table of counts against the nested file behind it. She wants to trace where the sample name, the live cell density and the percentage of living cells ended up.

In the Bio-Research plugin of Anthropic's knowledge-work-plugins repository, the instrument-data-to-allotrope skill's flattening guide maps each entry in the `measurement-document[]` array of ASM (hierarchical JSON) to flat CSV columns:

```
measurement-document[].
  sample-identifier              → sample_id
  viable-cell-density.value      → viable_cell_density
  viable-cell-density.unit       → viable_cell_density_unit
  viability.value                → viability_percent
```

The density is an object with a value and a unit, so it splits into two columns, `viable_cell_density` and `viable_cell_density_unit`. The viability value goes to `viability_percent`, and `sample-identifier` is shortened to `sample_id`. In the guide's example, `Sample_A` has a density of 2500000 in `(cell/mL)` and a `viability_percent` of 95.2.